Skewed categories, repeated cases, truncated text and broken rows can be found in an eval's case set at low cost, whatever its size. A developer evaluating a Claude API application writes a brief script that goes through all cases. It measures how many are exact or near duplicates, how labels or categories are balanced, and how prompt and expected-answer lengths are distributed. It also validates the schema, counts missing fields and reports plainly malformed rows. These programmatic checks form Tier 1 of the three-tier case-set audit.